**Do we have to reshape our existing routing pipeline to match Anthropic's sample function? It currently calls a classifier we trained years ago.**

No, it works the other way around. When Claude takes over from an existing automation built on traditional machine learning, give the function that wraps the Claude API call the same signature as that automation.

Anthropic's sample signature is for cases where there's nothing to match. In Python it accepts the ticket text as a string and hands back two values:

```python
summary, intent = classify_support_request(ticket_contents)
```

Here `summary` is Claude's one-sentence description of the request, and `intent` is the category label, such as `Order Tracking` or `Refund/Exchange`, which you can use alone to decide who gets the ticket.